Priya leads engineering at a logistics company that pays for Claude Enterprise. She had heard that Anthropic had a tool for finding security holes in source code and wanted to know whether her organization could get it yet or whether it was still restricted to a select few.

The tool is Claude Security, which scans code for vulnerabilities and proposes fixes. On April 30, 2026, Anthropic announced that Claude Security was available in public beta for Enterprise. According to that announcement, it was open to every Claude Enterprise organization, so Priya's company qualified by being on the Enterprise account type. She noted two conditions in her planning document: the release was labeled a beta, and the availability announced on that date applied to Claude Enterprise.